**Printing a divider between an agent's turns**

*Using the streaming tool runner in TS. Want a `---` after each Claude message, not after each chunk. Where does that go?*

In the outer loop. A runner from `client.beta.messages.toolRunner` (beta, Claude API TypeScript SDK) that was created with `stream: true` is consumed at two levels. The outer `for await` receives one runner iteration at a time, meaning one message, and the inner `for await` handles the stream events belonging to that iteration. Per-chunk work goes inside, and per-message work goes after the inner loop ends:

```typescript
for await (const messageStream of runner) {
  for await (const event of messageStream) {
    if (
      event.type === "content_block_delta" &&
      event.delta.type === "text_delta"
    ) {
      process.stdout.write(event.delta.text);
    }
  }
  console.log("\n---");
}
```

A consumed runner cannot be iterated a second time.